**The API span and its parents in a Java trace**

The API span is the OpenTelemetry span for the Claude API's part of a request, and it can sit inside an application's own trace. A span is one named operation within a trace. In Java, the link forms when the Anthropic SDK call runs while one of the application's spans is current. The API span then has two levels above it: the SDK span from the Anthropic Java SDK contains it, and the application's span contains the SDK span.